**Checking a model ID for pre-answer reasoning**

Before relying on Claude to work a problem out ahead of its reply, compare the `model` value against the supported IDs. Those numbered 4.x are `claude-haiku-4-5-20251001`, `claude-opus-4-5-20251101`, `claude-opus-4-6`, `claude-sonnet-4-6`, `claude-opus-4-7` and `claude-opus-4-8`. Those numbered 5 or 5.x are `claude-haiku-5-5`, `claude-sonnet-5`, `claude-sonnet-5-5`, `claude-sonnet-5-6`, `claude-opus-5`, `claude-opus-5-5`, `claude-opus-5-6`, `claude-mythos-5`, `claude-mythos-5-1`, `claude-mythos-5-2`, `claude-fable-5`, `claude-fable-5-1` and `claude-fable-5-2`. The remaining one is `claude-mythos-preview`. Each of these supports the Claude Platform feature called thinking.